A response from a Claude API application can be accurate yet badly formatted, or well formatted yet too long, and a single overall grade hides which case occurred. Scoring every independent property on its own, ideally through one call to the grading model for each, points to the cause, reproduces better and is simpler to calibrate. This approach is called atomic checks, with a metric set such as `{correct, formatted, concise}`.